More codebase context, higher quality results and lower cost and latency were the gains one early user attributed to prompt caching when Anthropic announced its March 2025 token-saving API updates for Claude 3.7 Sonnet. On the new limits that excluded cache reads from Input Tokens Per Minute (ITPM), the same user said: "With cache-aware ITPM limits, we are further optimizing our prompt caching usage to increase our throughput and get more out of our existing rate limits." The speaker was Scott Wu, co-founder and CEO of Cognition, the applied AI lab behind Devin, a collaborative AI teammate for engineering teams.